Tool input handling needs three checks when an older Claude Opus application moves to Claude Fable 5.2. For Claude Opus 4.1 or earlier, exact matches on a tool call's string parameters must tolerate trailing newlines, as in this Python comparison:

```python
matches = value.rstrip("\n") == expected
```

For Claude Opus 4.5 or earlier, a standard JSON parser should read the tool input. That group also enables fine-grained streaming individually on the user-defined tools that need it, in place of the beta header it removes, `fine-grained-tool-streaming-2025-05-14`.